**`usage.speed`: where to look, and when it falls behind**

`usage.speed` is the field to read in a Claude API response to find out which speed ran. Streams limit its usefulness with refusal fallback, where another model takes over a refused request. In a stream, the field holds the value from the first event. If a fallback model takes over later, its speed isn't shown in `usage.speed` or in any other field.